Transcripts that Enterprise Frontier Safeguards (EFS, in beta) delivers to your bucket aren't necessarily limited to requests tied to a Safety Case, the kind of record that your team reviews. They might also cover requests that never lead to one. Since Anthropic writes each Transcript as a copy of the prompt and response that your team can read, plan who has read access to the bucket that receives them.